**Checking where a SAML connection points**

To see whether Claude for Government's SAML sign-in is aimed at the intended identity provider, a tenant administrator can look at the single sign-on card on the Identity and access page. After SAML becomes active, that card shows what was read out of the pasted federation metadata. The two values listed there are the Entity ID and the SSO URL, and the administrator compares them with what is expected.